Pods for a wedding-planning assistant already hold tokens signed by the company's OpenShift cluster, but Anthropic knows nothing about that cluster yet. The developer is searching the Claude Console for the place to introduce the two.

This is the Anthropic side of Workload Identity Federation (WIF), and a wizard covers it:

1. Open the Workload identity page at `platform.claude.com/keys/workload-identity`.
2. Click **Connect workload**.
3. Select the **Kubernetes** tile.

The wizard creates three resources. It registers the federation issuer, which describes the cluster that signs the tokens. It creates an Anthropic service account, and it creates a federation rule that maps matching tokens to that account.

A team that prefers scripts can send the same values to the Admin API instead. In both cases, the rule's `fdrl_...` ID then goes into the pod's `ANTHROPIC_FEDERATION_RULE_ID` environment variable.